A bakery's ordering system keeps its own counter, adding one each time the developer edits the wholesale-quote assistant, so that it can later ask for a specific revision. The counter has drifted, and nobody trusts it.

Claude Managed Agents reports the real number. Both `agents.create()` and `agents.update()` return `version` in the response, and the developer should store it alongside `agent_id`. A home-made counter can go wrong because an update that changes nothing returns the current version without creating a new one.

For an agent that already exists, the current latest version is the `.version` field in the response of `GET /v1/agents/{id}`. With the ID and version in hand, a session can be pinned in Python:

```python
session = client.beta.sessions.create(
    agent={"type": "agent", "id": agent.id, "version": agent.version},
    environment_id=environment_id,
)
```